**Q: I opened `index.md` from a `/math-proof:siege` run and some lines have two statuses. What am I reading, and which status counts?**

The math-proof plugin's `/math-proof:siege` skill records each query (a question sent to a worker) as one line in `index.md` in the run directory, shaped "{Q} | status | abstract". `{Q}` is the query stem, and the status is answered, partial or no answer. The abstract is the first 300 characters of the worker's reply to the orchestrating session, not the answer file's contents, with newlines replaced by spaces. When a query is re-run, the same line is extended rather than a second one added:

```
{Q} | status | abstract | re-run: status | abstract
```

Where a re-run status appears, it is the one in force.